Rashid manages the Macs of a mobile agency. He has already restricted which hosts and folders Claude's coding sessions can reach. When the iPhone developers ask to let Claude run their apps on a simulated phone, he assumes the same restrictions will carry over.

They will not. In Claude Desktop on 3P (third-party), the managed key `iosSimulatorEnabled` shows the iOS Simulator in Code, the app's coding surface, on macOS 15 or later with Xcode. Its tools build and run apps outside Code's sandbox, and three keys do not limit them: `allowedEgressHosts`, `allowedWorkspaceFolders` and `blockReadsOutsideWorkingDirectories`. Builds run the project's scripts. The simulator uses the Mac's network and can open home folder files.

Rashid should decide on `iosSimulatorEnabled` with that reach in mind, because tightening those three keys changes nothing for the simulator tools.